A board game scoring app gives Claude a tool that records points, with a number argument `a` and a text argument `name`. When Claude calls it through the beta endpoint, the C# developer tries to assign the arguments directly to an `int` and a `string`, and the types don't match.

In the Anthropic C# SDK, a tool call in a beta Claude API reply is a `BetaToolUseBlock`, and its `Input` is `IReadOnlyDictionary<string, JsonElement>`. Each value is a JSON element that needs an extractor call. Narrow the `BetaContentBlock` with `TryPickToolUse`, index `Input` by argument name, then call the extractor for the expected type:

```csharp
if (block.TryPickToolUse(out BetaToolUseBlock? tu))
{
    int a = tu.Input["a"].GetInt32();
    string s = tu.Input["name"].GetString()!;
}
```

`block` is one item of `BetaMessage.Content`, returned by `client.Beta.Messages.Create`.